**Q: I heard a stronger Claude model at low effort can end up cheaper than a weaker one at high effort. Does that hold up?**

It can, and Anthropic recommends testing it. On CursorBench 3.2, Claude Fable 5.1 at low effort matched the performance of Fable 5 at high effort at a third of the cost. Anthropic gave two reasons. At low effort (the setting for how hard Claude works), Fable 5.1 did less work per task. Its prompt-cache reads were also priced at $0.25 per million tokens, versus $1.00 for Fable 5. Pricing did not explain the whole gap: even at Fable 5's prices, Fable 5.1 at low effort would have cost about 40% less.